**I set `thinking` to `disabled` on Claude Haiku 5.5 to speed up my agent, and now it sometimes types out a tool call instead of making it. Is that related?**

It can be. Thinking is the reasoning step before an answer, and removing it has a known quality cost in tool use. With thinking off on the Messages API, Claude Haiku 5.5, like the other models that allow the setting, can write a tool call as plain text. It can also skip a tool call that the task needs.

Turning off thinking suits short, routine tasks and lowers quality on tasks with several steps. If your goal is faster or cheaper responses, lower effort is the better first step, because the model can still think about the rare hard request.